A graduate student in ecology has a season of field measurements saved as messy spreadsheets. Before her committee meeting she needs to bring the data in, tidy it up, draw some charts, and try a predictive model. She works with Claude and wonders whether one add-on covers all of these steps.

The Claude marketplace lists a plugin called Stats Compass. Its listing describes it as "Multiple data science tools for data loading, cleaning, visualization, and ML workflows", where ML stands for machine learning. Those four areas match her list: loading brings the measurements in, cleaning tidies them, visualization covers the charts, and the ML workflows relate to the model.

To get it, she opens the Stats Compass page at https://claude.com/marketplace/plugins/stats-compass and selects "Add to Claude", which opens in a new tab.